A new deputy administrator at a state transportation agency is reading handover notes full of phrases like "40 on this tier, 12 on that one." He asks his predecessor what exactly is being counted: devices, logins, departments?

The unit is the **seat**. In Claude for government, one seat entitles one person to use Claude, so forty seats on a tier means forty people can be seated on it. Seats never exist without a category, because every seat belongs to a **seat tier**. That is why the notes give a number per tier instead of one total. It also explains the checks on the **Seats** page in the tenant admin portal, which are made per tier. A save there is rejected if the organizations on a billing account would together hold more seats than the pool has for a given tier.